**Q: I keep seeing "HIPAA Authorization" in protocols drafted with the clinical-trial-protocol skill. What is that form supposed to allow and spell out?**

For US studies, protocol Section 10.3 (Confidentiality and Privacy) in Anthropic's clinical-trial-protocol skill has participants sign a HIPAA Authorization for the use and disclosure of their Protected Health Information (PHI). It covers use of PHI for research, disclosure to the sponsor, disclosure to regulatory authorities, and disclosure for safety reporting. The form itself must specify the types of PHI to be used, who may use or disclose it, the purpose, the expiration (or a statement that there is no expiration), and the participant's right to revoke.